Three reviewers at a hackathon-hosting platform each tag the same batch of flagged prompts, and a merge script concatenates their tags into `["cyber", "cyber", "cyber"]` before reporting the misuse to Anthropic.

That list would invalidate the report. In Enterprise Frontier Safeguards (beta) on Claude Platform, the batch is a Safety Case, and the team answers it with a response file. Confirming a problem means setting `determination` to `violation` and giving `policy_categories` one to four confirmed values, each appearing once. The script should deduplicate, producing these fields:

```json
"determination": "violation",
"policy_categories": ["cyber"]
```

Reviewers pick values from the `policy_categories` list in the Safety Case itself and fall back on `other` when none fits. Every category has to be a value that a Safety Case can hold. An empty list doesn't work with `violation`.